A ferry operator's website answers timetable questions with Claude, and its PHP developer follows those requests through OpenTelemetry spans, the timed records that make up a trace. The same application also has an admin page where staff try out new prompt wording dozens of times a day. Those trial runs crowd the traces, and the developer's stopgap is to filter them out by hand.

The Anthropic PHP SDK can switch spans off for one client. Constructing it with `openTelemetry: false` keeps that client from producing them:

```php
use Anthropic\Client;

$client = new Client();                          // passenger questions
$quietClient = new Client(openTelemetry: false); // staff prompt trials
```

The admin page sends its requests through `$quietClient`. The setting belongs to that one client, so the registered tracer provider stays in place for the passenger-facing `$client`.